**Q: I'm about to create a telemetry destination on the Claude API for the first time. Which headers should I send, and where does my key go?**

The reference request for `POST /v1/organizations/telemetry_destinations` on `api.anthropic.com` sends three headers. Your API key goes in the `Authorization` header as a Bearer token:

```bash
-H 'Content-Type: application/json' \
-H 'anthropic-version: 2026-10-21' \
-H "Authorization: Bearer $ANTHROPIC_API_KEY"
```

`Content-Type` marks the body as JSON, and `anthropic-version`, an optional header on this endpoint, is set to `2026-10-21`. Keep the double quotes on the `Authorization` line so that the shell expands `$ANTHROPIC_API_KEY`. These headers apply to your call to Anthropic. They are separate from the optional `headers` body parameter, which registers headers that are sent to your OpenTelemetry collector with every delivery.